`AsyncAPIResponse` is the class that `.with_raw_response` returns on the async client of the Anthropic Python SDK v1. Its `parse()`, `read()`, `text()` and `json()` methods are coroutines, so each call needs `await`. Metadata is different: `response.headers["request-id"]` remains plain attribute access. On the sync client, `response.parse()` is called exactly as it was in 0.x.

```python
response = await client.messages.with_raw_response.create(...)
print(response.headers["request-id"])
message = await response.parse()
```